**I found an update endpoint for plugin marketplaces. Can I rename ours with it, or what does it actually change?**

It cannot rename anything. In the Claude Enterprise Plugins API, `POST /v1/organizations/plugin_marketplaces/{marketplace_id}` sets the default installation setting of an organization-owned marketplace, meaning the organization-wide value for its plugins that have no setting of their own. The only field you can update is `default_installation_preference`, and you must include it. A marketplace's name is fixed for its lifetime.

The call needs the `write:plugins` scope and returns the marketplace. In the Python SDK:

```python
client = anthropic.Anthropic()

marketplace = client.organization.plugin_marketplaces.update(
    "marketplace_01Lp8uM5qS1yG6tV3aW4kQ7r",
    default_installation_preference="available",
)
print(marketplace.default_installation_preference)
```